To get an outside company's tools working with Claude, begin with what that company has documented about its server. Next, check that you hold the authentication credentials the server calls for. Finish by carrying out the connection instructions the company wrote for that server. Go ahead only with a server you trust and whose security practices and terms you have reviewed. This three-step sequence is how a Claude API developer using the Anthropic MCP connector API connects to a remote MCP server.